During a weekend cleanup, an administrator at a ticketing marketplace switched the security team's Claude workspace from Enterprise Frontier Safeguards (EFS, the beta offering that keeps stored prompts and responses in the company's own cloud account) to Legacy ZDR. On Monday, the exploit review service meets standard cyber safeguards and cannot use its Claude Mythos model.

The switch explains both symptoms. The service depended on the Cyber Verification Program, and a workspace on Legacy ZDR has program access only with a data retention exemption (Anthropic's authorization to use Claude Fable or Claude Mythos models under Legacy ZDR) that covers the program. Having come from EFS changes nothing. Lacking such an exemption, requests fall under standard cyber safeguards, and the Claude Mythos models that come with the program are unavailable. The fix is to send this traffic from a program-enabled workspace using EFS or Anthropic-managed storage.